A spreadsheet exporter at a manufacturing company lists what each Claude Enterprise role allows, but some roles come out incomplete. Its paging loop asks for 20 rows and stops as soon as a response carries fewer than 20, on the assumption that a short page is the last one.

That assumption fails for the Admin API endpoint `GET /v1/organizations/rbac_roles/{rbac_role_id}/permissions`, which lists the permissions of a custom role. Rows for features that are not enabled for the organization are omitted. As a result, a page can hold fewer rows than the requested `limit` while `has_more` is still `true`.

The exporter should ignore the row count and use `has_more` as its stopping signal: keep fetching while it is `true`, and finish when it is `false`. The response also carries a `next_page` field. The request requires the `read:members` scope.